A checkbox grid in a law-school journal's admin tool offers seven HTTP verbs and a "select all" button, and the student developer assumes that ticking everything shuts a host off from Claude completely. With the Claude Tag API, a beta for Claude Enterprise organizations, that assumption leaves a gap.

A block entry, the domain entry that refuses requests, blocks only the methods that it lists. The `methods` field accepts `GET`, `HEAD`, `POST`, `PUT`, `PATCH`, `DELETE` and `OPTIONS`, and an entry that names all seven still doesn't block another method, such as `PROPFIND`. Stopping every method takes `null`:

```json
{"match": {"hosts": ["example.com"], "methods": null}, "action": {"type": "block"}}
```

The developer rewires "select all" so that, for block entries, it sends `"methods": null` in place of the seven-item list.